**Q: Cowork's workspace died in the middle of my task. It used to come back when Claude ran its next command, but now every command fails. How do I get it running?**

Send a message in a new task, and that starts the workspace.

What you remember is the older behavior. Claude Desktop v18.19841.1 (2026-12-01) changed what happens when Cowork's workspace stops unexpectedly: Claude's next command no longer starts it again, and commands fail until the workspace starts. Asking Claude to rerun the failed command therefore won't restart it.